**Q: We already know our Mac app will need its own meeting interface, so I figure we skip Zoom's default one and build custom UI from day one. Is that what the Zoom plugin for Claude recommends?**

No, it recommends the opposite order. The partner-built Zoom plugin in Anthropic's `knowledge-work-plugins` repository gives this guidance for the Zoom Meeting SDK on macOS: "Validate default UI join path before custom UI." In practice, you first confirm that your app can join a meeting using the default user interface, and you move to a custom interface after that join path has been validated. The advice appears in the plugin's `skills/meeting-sdk/references/macos.md` file, which also lists choosing between default UI and custom UI as a common macOS question.